Payments, refunds, payouts and transfers of funds are four things that one merchant connector for Claude will not initiate, even though it shows payment-related records. Through it, a merchant can see recent transactions, transaction summaries, settlements and payouts, along with the merchant profile, stores, POS terminals and the status of service tickets. That connector is Pine Labs One, which links Claude to a Pine Labs account.